Amazon takes on both storage and review for retained Claude requests that come from end customers outside Enterprise Frontier Safeguards (EFS) on Amazon Bedrock. An end customer is a customer of a platform, which is a company serving Claude through Bedrock. EFS would keep retained prompts and responses in customer-controlled storage, but a customer without it has no such arrangement. Amazon's role applies only when the requests are retained. It also covers an end customer who once had EFS and then left it or lost approval.